**Some of our External Storage isn't tied to any user profile. How do I find just those with the Claude API? There's no ID to filter on.**

Use an empty entry. On the List External Storage endpoint (`GET /v1/organizations/external_storage`, in beta), the optional `user_profile_ids[]` query parameter normally limits results to External Storage bound to one of the given `uprof_...` user profile IDs. An empty entry in that array has a special meaning: it matches storage that is bound to no user profile.

An empty entry is therefore different from leaving the parameter out, since omitting `user_profile_ids[]` applies no user profile filter. The array holds at most 10 entries, counting repeats.